`.mcp.json` is the file that pre-configures specific MCP servers for the marketing plugin in Anthropic's repository anthropics/knowledge-work-plugins. Those servers are not the only ones allowed: any MCP server in the same category works. A category is a type of tool, such as chat, design or SEO. For chat, for instance, Slack is the included server and Microsoft Teams is listed as another option.